**`axt-verify` keeps ending with status `1`. Tempted to delete the state file and start clean. Bad idea?**

Yes. Status `1` is a verification failure of your Access Transparency transparency log (in beta), and the state file is evidence. Keep it and the output, and report the failure to your Anthropic account representative or Anthropic support as a security finding, not a transient error.

One cause is worth ruling out first. If every new event fails because its inclusion proof does not reproduce the signed root hash, your release may not rebuild the log's newest leaf version (entry format). If you are behind, copy the state file, keep the copy and output, and run the newest release on the original. Failures that remain are a security finding.